**Q: Braze connector for Claude: which tools handle campaigns?**

The Claude marketplace listing for the Braze connector names three campaign tools: `get_campaign_list`, `get_campaign_details`, and `get_campaign_dataseries`. Note the spelling of the third one. It writes `dataseries` as a single word, while the connector's comparable canvas tool, `get_canvas_data_series`, separates the words with an underscore. All three campaign tools carry the `get_` prefix. Campaigns are one of the 16 categories of Braze tools that the connector gives access to, but they fall outside its limited write support, which covers only content blocks, email templates, and media library asset uploads.